**Q: What comes back when a cron job is deleted? Can I tell if it was a wakeup?**

The `CronDelete` tool in the Claude TypeScript Agent SDK returns the `id` of the deleted job, plus one optional marker:

```typescript
type CronDeleteOutput = {
  id: string;
  endedLoopWakeup?: true;
};
```

`endedLoopWakeup: true` is present when the deleted job was a wakeup, such as one that the `ScheduleWakeup` tool set. Its type is the literal `true`, so the field is either true or absent and never false. The marker requires Claude Code v2.1.321 or later. On an earlier Claude Code version, a missing `endedLoopWakeup` doesn't show whether the deleted job was a wakeup.